The Maven Bio connector, a life sciences data plugin listed in the Claude marketplace, includes deal benchmarking among its capabilities. For this purpose its listing names three kinds of data: public-company financials, financing rounds and BD (business development) deals. The listing describes the data as filterable by indication, so results can be narrowed to a chosen indication.